Only one value works no matter which kind of Skill a Claude Messages API request names, and that is `latest`. For a specific version, the shape splits by source. A Skill that a developer uploaded (type `custom`) expects a version ID, for example `skver_01AbCdEfGhIjKlMnOpQrStUv`, while a Skill pre-built by Anthropic (type `anthropic`) expects a date-based string, for example `20251013`. All of these go in the optional `version` field of the Agent Skill's entry under `container`.